**Worked example: one session with the security-guidance plugin**

A developer works in a git repository with Claude Code and the security-guidance plugin active. This walkthrough shows which review fires at each point.

**First message: "Add an endpoint that returns an invoice by ID."** Claude edits two files, runs a Bash command that generates a third, and has a subagent update a fourth. Claude replies, which ends the turn, meaning one round of message, work and reply. The plugin diffs the working tree, and all four files are in the diff, because edit tools, Bash commands and subagents all count. Four is well under the limit of 30 changed files per turn.

**The follow-up.** Claude's reply was already on screen, since the review runs in the background. Suppose the separate security review reports that the endpoint lacks an ownership check. Claude is re-prompted with the finding and fixes it, and the developer sees the finding along with the resolution. The review can fire at most three times consecutively before it yields to the developer.

**Second message: "Commit this."** Claude runs `git commit` with its Bash tool, and that starts the deeper commit review in the background. It is agentic when Python 3.10 or later and the Claude Agent SDK are in place. This uses one of the 20 commit and push reviews allowed per rolling hour. If its findings merely repeat what the end-of-turn review reported, Claude gets no new prompt, and a clean commit shows nothing from this layer.

**A manual commit.** The developer fixes a typo and commits using the `!` shell escape inside the session. No commit review follows. Commits from the developer's own shell, by that route or in another terminal, are outside this layer. Asking Claude to run `git push` would trigger it again.